A Claude Design prototype created in a Claude Code session is built from that same session: you stay there and ask Claude to build it. The design is saved under Artifacts, so you can return later by opening it from there. The button next to Share reopens the Claude Code session that made the design, where you can continue with the implementation.